An hour of searching Anthropic's pages turned up nothing about one particular ticketing company. Dmitri is writing a concert-recommendation bot on the Claude API and expected a universal recipe for hooking up that company's hosted tools.

He was looking in the wrong place. The ticketing company exposes its tools through a remote MCP server, meaning a server that gives remote access to services and tools over the MCP protocol. The Anthropic MCP connector API is how his app connects to it, but the connection instructions are specific to each server and are provided by the company behind it. Dmitri needs the ticketing company's instructions, and another provider's would not be a substitute.

Before following them, he reviews that server's documentation and confirms he has the necessary authentication credentials. He also reads its security practices and terms, since he should connect only to servers he trusts.